# Reference card: Developer: Reload Window and the Claude Code VS Code extension

**Developer: Reload Window** is a command in VS Code's Command Palette, which opens with `Cmd+Shift+P` on Mac or `Ctrl+Shift+P` on Windows/Linux. It is the prescribed step for three problems in the chat panel of the Claude Code extension.

| Problem | Do this first | After the reload |
| - | - | - |
| The chat panel is empty when it opens | Update the extension to v2.1.309 or later | If `Claude Code couldn’t load` appears, try the steps in that notice |
| `Not logged in · Please run /login` | Sign in on the screen that opens by itself, and reload only if none opens | Sign in |
| A freeze or `Something went wrong` while a conversation loads | Go straight to the reload | On extension version 2.1.301 or later, two failed loads lead to a new chat |

## A notice you may see after reloading

A reload can end with a new chat and a notice that includes the words `was not reopened`. This tells you that the conversation failed to finish opening twice in a row, which is why the new chat opened in its place. Nothing in the conversation was changed. Click **Open it anyway** for another try.